**Q: Does a Claude Mythos 5 agent force me into a Mythos or Fable advisor, or is Opus an option?**

Opus is an option. In the advisor tool (beta), the executor does the task and the advisor supplies guidance. Claude Fable 5, Claude Mythos 5, Claude Opus 5.5 and Claude Opus 5 as executors share the nine-model list that Claude Opus 5.6 uses: Mythos 5.2, Fable 5.2, Mythos 5.1, Fable 5.1, Mythos 5, Fable 5, Opus 5.6, Opus 5.5 and Opus 5. So `claude-opus-5`, `claude-opus-5-5` or `claude-opus-5-6` can each advise a Fable 5 or Mythos 5 executor.

Opus 5.6 is a Covered Model: even as advisor it requires 30-day data retention unless your organization qualifies for zero data retention, and the request fails otherwise. Opus 5.5 isn't a Covered Model.